**Q:** In the claude-quickstarts OpenShell demo my second message logged `(restarting)` rather than `(creating)`. I take it the sandbox is tied to the session and gets reused, not built fresh each time?

**A:** That's correct. In `openshell/`, one of the self-hosted sandbox demos for Managed Agents, the sandbox belongs to the session. The `on-work.sh` script runs `ant beta:worker run` inside an NVIDIA OpenShell sandbox confined by `policy.yaml`, and it pipes the per-session token to the worker over stdin. When the worker exits, `on-work.sh` stops the sandbox, and it restarts that sandbox for the session's next message. The first log line looks like this, with `(restarting)` in place of `(creating)` for later messages:

```
[on-work] session=sesn_... work=sesn_... sandbox=shs-... (creating)
```